**Sessions, uploads and credentials need their own commands**

Starting a Managed Agents session, uploading a file and storing a credential each take a direct call. In the Anthropic CLI these are `ant beta:sessions create`, `ant files upload` with `--file`, and `ant beta:vaults:credentials create`. Sessions are typically created per task by application code through an SDK. None of the three can be declared in a repository file and synced, since credentials, uploaded files and sessions are not managed by `ant apply`.